# Worked example: individual recording consent in a Zoom Video SDK web app

Suppose a web app built on the Zoom Video SDK for Web runs sessions with individual recording enabled. Under that setting, participants must consent. This example wires up the prompt using the `RecordingManager` class from the cloud recording guide in the partner-built Zoom plugin, part of Anthropic's knowledge-work-plugins repository.

**The signal.** Consent activity arrives through the `individual-recording-change` event, with `state` and `userId` in the payload. When the host asks a user to accept individual recording, the state is 'Ask'. The states 'Accept' and 'Decline' report that a user agreed or refused.

**The setup.** Calling `init()` on the manager obtains the recording client (the object that holds the recording methods), reads the starting status through `getCloudRecordingStatus()` and registers two listeners. The `recording-change` listener updates `currentStatus` and calls `onStatusChange`. The consent listener reacts only to 'Ask':

```javascript
this.client.on('individual-recording-change', (payload) => {
  if (payload.state === 'Ask' && this.onConsentRequired) {
    this.onConsentRequired();
  }
});
```

**The prompt.** The app assigns a callback that opens its dialog:

```javascript
const recordingManager = new RecordingManager(client);
recordingManager.init();

recordingManager.onConsentRequired = () => {
  showConsentDialog({
    onAccept: () => recordingManager.acceptConsent(),
    onDecline: () => recordingManager.declineConsent(),
  });
};
```

**The answer.** Each wrapper passes the participant's choice to the SDK. `acceptConsent()` awaits `acceptIndividualRecording()` on the recording client, and `declineConsent()` awaits `declineIndividualRecording()`. An app without the manager class calls them directly:

```javascript
await recordingClient.acceptIndividualRecording();
await recordingClient.declineIndividualRecording();
```